**Telling apart 400 responses when fetching a work item**

An HTTP 400 on a request for one self-hosted work item can carry either `organization_on_hold` or `claude_code_key_creator_not_member`. Since the two share a status, the field that distinguishes them is `error.details.error_code` in the response body. Error handling should also allow for the general HTTP errors that any Claude API method may produce. Both codes are listed for the beta Get Work Item endpoint, `GET /v1/environments/{environment_id}/work/{work_id}`.